An associate at a boutique firm spends the morning on a retailer's AI project and the afternoon on a manufacturer's. She keeps losing track of which notes belong to which engagement and wants each one to have its own space.

The `matter-workspace` skill in AI Governance Legal, a Claude marketplace plugin, manages matter workspaces. It is file-management logic for keeping one client's or engagement's context separate from every other. Its actions are new, list, switch, close, or detach (practice-level).

She uses new to set up a workspace for the retailer and another for the manufacturer. After lunch she uses list to see her workspaces and switch to move to the second one. When the retailer's engagement ends, she uses close. Detach is the practice-level option among the five.